To change how a Claude Agent SDK session runs, such as its model or turn cap, a developer hands a configuration object to the `query()` function alongside the prompt. Each field in it is optional, which means a single setting is enough:

```typescript
query({
  prompt: "Summarize the open TODOs in this repo",
  options: { maxTurns: 8 },
})
```

TypeScript calls the type of this object `Options`, while the Python equivalent is named `ClaudeAgentOptions`.